**Cache breakpoints inside a browser batch**

To learn where a cache breakpoint placed within a multi-call browser turn takes effect, look at the computer use tool's parameters, under `cache_control`. Most other batch rules of the Claude API's browser use tool also come from computer use, including the requirement that the following `user` message answer each `tool_use` with its own `tool_result`. The browser toolset, `browser_toolset_20260801`, departs from that contract in just two places: the halt text for skipped calls and the `content` of successful results.